**Where the "Reset for free" button appears in Claude**

"Reset for free" is the button that redeems a limit reset, an offer given occasionally to eligible Claude plans to restore usage. It shows up in two places. One is the **Limit resets** section of Settings > Usage. The other is the message that Claude displays when a user reaches a usage limit. The button isn't currently available in Claude Code in the terminal or IDE.